Two `429` responses appear in a moving-company quote assistant's renewal log. The first mover's tokens renewed fine after a pause, while the second mover's account ended up blocked.

Anthropic's Python refresh sample for Linked billing (Claude Platform OAuth, in beta) handles a refusal according to which request received it. That covers a `429` and a `503` refusal, meaning status 503 with a `retry-after` header and `"type": "error"` at the top level of the body.

On the first request nothing was revoked, so the sample restores the original tokens and raises `httpx2.HTTPStatusError`:

```python
save_tokens(connection_id, tokens)
response.raise_for_status()
```

Your code then waits at least as long as `retry-after` says, or backs off if a `429` lacks the header, and sends again.

The second request follows a first one that might have taken effect, so any status other than `200` leaves the connection on hold:

```python
if response.status_code != 200:
    raise hold_error(connection_id, "The second refresh failed.")
```